# Code review: request body for a deploy pipeline's federation rule

A pull request adds this body for the Claude API's beta endpoint `POST /v1/organizations/federation_rules`, which creates a rule for exchanging an external issuer's JWTs for OAuth access tokens:

```json
{
  "issuer_id": "fdis_01SDCCSbTxrXDpWc1phhtcfK",
  "match": {"audience": "audience"},
  "name": "prod-deploy-pipeline",
  "oauth_scope": "workspace:developer",
  "target": {"service_account_id": "svac_01SDCCSbTxrXDpWc1phhtcfK"},
  "workspace_id": "wrkspc_01AbCdEfGhJkLmNpQrStUvWx"
}
```

**Overall shape.** The six top-level keys are the expected ones: `issuer_id`, `match`, `name`, `oauth_scope`, `target` and `workspace_id`. Keep `workspace_id`, because it is required unless `applies_to_all_workspaces` is true.

**On `match`.** This needs to change, since `audience` alone is not sufficient. A rule's `match` object can hold `audience`, `claims`, `condition` and `subject_prefix`, and a request needs at least one of the last three. A wildcard-only `subject_prefix` such as `*` does not count. To accept only pushes to the main branch of one repository, use `claims`, a map from claim names to strings. Quote the repository and owner IDs as strings too.

**On `target`.** Name the service account with both `service_account_id` and `"type": "service_account"`. The `service_account_name` field shows up in the response's `target`, and the request pattern does not include it.

Suggested revision:

```json
{
  "issuer_id": "fdis_01SDCCSbTxrXDpWc1phhtcfK",
  "match": {
    "claims": {
      "event_name": "push",
      "ref": "refs/heads/main",
      "repository_id": "123456789",
      "repository_owner_id": "987654321"
    }
  },
  "name": "prod-deploy-pipeline",
  "oauth_scope": "workspace:developer",
  "target": {
    "service_account_id": "svac_01SDCCSbTxrXDpWc1phhtcfK",
    "type": "service_account"
  },
  "workspace_id": "wrkspc_01AbCdEfGhJkLmNpQrStUvWx"
}
```

Membership is not checked at creation. Token exchange is rejected unless the service account is a member of the resolved workspace, and it is implicitly a member of the default workspace.